The lead-finder skill in Anthropic's Small Business plugin has a web research path for owners who have not connected Apollo. Its sourcing guide describes this path as "Slower, smaller, and often higher quality per row because each company was actually looked at." The guide then gives Claude a direct instruction about how to regard the results: "Do not treat this as degraded output."